**Q: How do I write a full table name in each of the big warehouses?**

It depends on the dialect. The SQL dialect reference of the data-context-extractor skill, in Anthropic's knowledge-work-plugins repository, gives these forms:

```
BigQuery               `project.dataset.table`
Snowflake              DATABASE.SCHEMA.TABLE
PostgreSQL/Redshift    schema.table
Databricks/Spark SQL   catalog.schema.table   or   schema.table
MySQL                  `database`.`table`
```

BigQuery and MySQL both use backticks, but they place them differently: BigQuery wraps the whole three-part name in one pair, while MySQL wraps the database and the table separately. PostgreSQL/Redshift names are lowercase by convention. In Databricks, the three-part `catalog.schema.table` form is the Unity Catalog form, and the two-part `schema.table` form is the alternative.